**Reading an OIDC-to-Anthropic binding in Terraform**

When an identity from an outside OIDC (OpenID Connect) issuer is bound to Anthropic, the authorization rule that does the binding is called a federation rule. A Terraform configuration that needs to look one up uses a data source from Anthropic's provider, which is installed with `source = "anthropics/anthropic"` and is public beta, pre-release software. That data source is named `anthropic_federation_rule`.